**Q: What wording gets flagged by ib-check-deck?**

Anything that breaks the investment banking register, meaning the formal style that IB decks are written in. The language polish step of `ib-check-deck`, a skill in the Pitch Agent plugin from Anthropic's anthropics/financial-services repository, has Claude scan for casual phrasing such as "pretty good" or "a lot of". It also looks for contractions, exclamation points and vague quantifiers that come without numbers. Inconsistent terminology, where one concept goes by different names across the deck, is flagged too. For suggested replacements, the skill points Claude to the patterns kept in `references/ib-terminology.md`.